After editing her organization's central Claude Code policy, Elena hears from developers that a warning has appeared. Their network is fine and they are signed in, so the obvious checks turn up nothing.

The developers' "Remote managed settings failed to load" warning carries this cause:

```text
no setting in the server response could be applied as written
```

It means the server answered, but none of the settings it returned passed validation. The fix for a developer is to ask the administrator to correct the settings on the server, and Elena is that administrator, so she reviews the server-managed settings she changed. Colleagues on older installs see different wording: before Claude Code v2.1.282, this same cause read `server returned invalid settings`.